`content_block_delta` fires only once for a `compaction` block, the summary written by threshold compaction in the Claude Messages API (beta header `compact-2026-01-12`). This differs from how text blocks stream. The full sequence for the block has three events: `content_block_start`, then the single delta containing the complete summary, then `content_block_stop`. No intermediate pieces of the summary are streamed along the way.